`mcp-ai-builder-authoring` is a skill in the Unbounce Landing Page Builder plugin for Claude. It explains how to build or edit an Unbounce AI Builder v1 page through Unbounce MCP. The tools named in its marketplace description include:

- `get_ai_builder_catalog`
- `create_ai_builder_page`
- `get_ai_builder_document`
- `edit_ai_builder_page`
- `create_ai_builder_variant`

Classic Unbounce pages fall under other skills in the same plugin.